**The `skills-2025-10-02` beta header**

`skills-2025-10-02` is a beta header for Skills on the Claude API, and it is no longer required. Skills, the folders of instructions that Claude loads for specialized tasks, are generally available on the Claude API and work with the standard `client.messages.create` call in the Anthropic Python SDK with no beta header. Requests that still send `skills-2025-10-02` continue to work unchanged, so existing code that includes the header keeps running.